**Q: If I set `max_tokens` to 2000 in a Claude Messages API request, will I get a 2000-token answer? And how high can I go?**

`max_tokens` is a ceiling and not a target length. This body parameter of `POST /v1/messages` is a number that sets the maximum number of tokens to generate before stopping, and the model may stop before reaching it. With this setting, a reply can be shorter than 2000 tokens:

```json
{"max_tokens": 2000}
```

The smallest accepted value is 0. There is no single upper limit, because different Claude models have different maximum values for `max_tokens`. Check the maximum for the specific model you are requesting.